# Links, names and prompts: how Cowork treats local files

Cowork in Claude Desktop works in folders on the user's computer, and a project mounts its folders at the start of each session. Several file system rules apply.

A symbolic link is a pointer to another path. When a project folder is reached through one, Cowork looks at where the link sits and where it leads. If it sits inside another of the project's folders, or inside a folder used by a Cowork task on the task list, and leads outside that folder, the folder isn't mounted. The session begins without it, the app reports this, and the remedy is to put the actual folder in the project in its place.

A hard link gives one file a second name, and none can be made in a connected folder. `ln` without `-s`, `cp -l` and `git clone --local` fail there; copying the file and cloning without `--local` are the replacements. On a folder holding hard-linked files, `cp -a`, `rsync -H` and `mv` from outside the folder report an error and leave a single name for each such file, and so does extracting an archive with hard links. `cp -r`, or `rsync` without `-H`, is the way to copy.

Files dragged into a project never overwrite. A second `notes.txt` in the first folder becomes `notes (1).txt`, and once all names through `notes (19).txt` are used, the file isn't copied.

Opening files brings permission prompts. Microsoft Office and OpenDocument files that can contain macros, such as `.docm`, `.xls` and `.odt`, prompt on every opening. Other files prompt at most once per task, on first being opened in another app.